**Building test fixtures for a Claude Managed Agents event handler (Python)**

A handler for Claude Managed Agents session events can be unit tested with plain dictionaries that mirror the JSON payloads. Start with an idle session that is waiting on the user and a finished model request:

```python
IDLE = {
    "id": "sevt_456",
    "processed_at": "2026-04-07T04:27:43.197Z",
    "stop_reason": {"event_ids": ["sevt_123"], "type": "requires_action"},
    "type": "status_idle",
}

REQUEST_END = {
    "type": "span.model_request_end",
    "id": "sevt_456",
    "is_error": False,
    "model_request_start_id": "sevt_123",
    "model_usage": {
        "cache_creation_input_tokens": 0,
        "cache_read_input_tokens": 6656,
        "input_tokens": 3571,
        "output_tokens": 727,
    },
    "processed_at": "2026-04-07T04:11:32.189Z",
}
```

`IDLE` is an example `session.status_idle` payload. Assert that the handler reads `stop_reason`, since that object explains the stop and the sort of follow-up the user owes. It contains both a `type` and a list of `event_ids`.

For `REQUEST_END`, check that `is_error` is handled as a boolean, and add a copy of the fixture with the flag set to `True`. Also assert that the handler keeps `id` and `model_request_start_id` separate, as both hold event IDs.

Add a third case for `agent.thread_context_compacted`, which Managed Agents emits after summarizing the conversation history to make it fit the context. The test should confirm that `pre_compaction_tokens`, the measure of how much was squeezed, reaches your logs.

One trap concerns `session.usage`, the event with a session's cumulative totals. Its `server_tool_use` counts cover `web_search_requests` and `web_fetch_requests`. A live test that expects the fetch count to rise after the agent fetches a page will fail: web fetch is not metered, so that informational count is currently always 0.